**Q: So Anthropic's forecast for 2026 is basically about getting humans out of the coding loop?**

It isn't, and the report says so directly. Trend 4 of Anthropic's 2026 Agentic Coding Trends Report is titled "Human oversight scales through intelligent collaboration," and it states that the aim is not removing humans from the process but "making human attention count where it matters most." According to the report, perhaps the most valuable capability developments in 2026 will be agents learning when to ask for help rather than blindly attempting every task, and humans stepping in only when required. Such agents would recognize situations that need human judgment, flag areas of uncertainty and elevate decisions with potential business impact.